**Contents of the long "mannered prose" definition**

The long form of the "mannered prose" instruction for Claude Fable 5.1 opens by defining the fault as substituting metaphor and flourish for direct statement. It then gives contrasting pairs, including "this point earns its keep" written in place of "this point still matters." It names two costs: the reader has to work harder, and metaphors bring connotations that the writer did not choose and cannot control. It ends by directing the model to use a literal phrase whenever one is available. A one-line version also tends to work:

```text
Please remove all mannered prose.
```